**Can I do hourly buckets grouped by project plus a chat tag?**

No. In the Claude Platform Usage and Cost Analytics API (beta tag reporting, header `analytics-usage-cost-2026-08-24`), `tags.claude_apps[<key>]` groups by a tag with chat and session tags included. Combined with `claude_project_id`, it requires `time_bucket_width` to be `1d` or not set:

```
group_by[]=claude_project_id&group_by[]=tags.claude_apps[cost_code]&time_bucket_width=1d
```

Because this sets `time_bucket_width`, `ending_at` is also required. On its own, one `claude_apps` tag has the project tag limits: 31 days at `1d` or unset, 3 days at `1h`, and 6 hours at `1m`. Adding another dimension such as `model` limits the range to 3 days and rules out `1h` and `1m`. Adding any other tag also caps it at 3 days.